**A Go shop whose agent must call its own seat-map function**

A regional bus operator writes its backend in Go. Its rebooking agent has to call an in-house function that looks up free seats, and the team wants jobs to start on notification rather than through constant checking.

Both needs point to an SDK worker for self-hosted Claude Managed Agents (beta). A worker is the process on your side that claims work from the queue, and SDK versions exist for Python, TypeScript and Go. They support always-on polling, webhook triggering, one sandbox per session, custom tools, and memory stores with configurable sync.

The `ant` CLI worker shares always-on polling and sandbox per session, but it lacks custom tools and webhook triggering, and it syncs memory stores with default settings. Any one of those three needs calls for the SDK. The operator has two, so it builds on the Go SDK worker and provides a webhook endpoint that Anthropic can reach.